**When is on-demand retrieval enough?**

*Our architect says a full warehouse copy of Claude Compliance API data is standard practice. I'd rather query when needed. Who's right?*

Querying on demand is the default. A separate archive is needed only where data must outlive its retention period or its deletion:

- Activity metadata or local session transcripts needed beyond 6 years.
- Chat and file content whose retention policy is shorter than your eDiscovery horizon.
- Local transcripts needed past a finite custom retention period.
- Chat content or remote session transcripts needed after deletion, as under a legal hold.
- Claude Tag transcripts you must retain, which are deleted with their channel or Slack workspace.
- Content that a workflow might hard-delete.

Outside those cases, rely on direct API retrieval and avoid maintaining a parallel copy.